While attached to a background Claude Code session that is migrating test fixtures, Kofi asks a side question with `/btw`. The answer is taking a while, and another of his sessions needs input. He'd rather not sit watching the overlay or throw the question away.

In Claude Code v2.1.257 or later, he can simply press `←`. That key detaches from an attached background session even while the `/btw` overlay is open, taking him back to agent view, the research-preview list of background sessions opened with `claude agents`. The side question that's still answering keeps running while he is away.

The next time Kofi attaches to the fixtures session, the overlay reopens, showing either the question still in progress or its finished answer. This behavior requires v2.1.257 or later.